The draft is finished, it looks complete, and Jonah's cursor is over the send button. Skimming once more, the product manager spots a non-goal about admin accounts that he doesn't remember deciding when Claude Cowork interviewed him.

That is expected behavior: Claude Cowork fills gaps in a PRD (product requirements document) with reasonable guesses, and unchecked guesses are what design review catches. Jonah should do three things before sending. First, he reads the draft's goals and non-goals (what the team will and won't do) against what he said in the interview. Second, he confirms that every flagged open question is one he actually left open. Third, he fixes anything that he did not decide, including the line about admin accounts. Once those corrections are made, the PRD can go to design review.